Impel's account teams prepare monthly business reviews for dealers with help from Claude. Anthropic's customer story on Impel, a company that builds vertical AI solutions for automotive dealers and OEMs, says Claude drafts each brief straight from Snowflake and surfaces the moments worth spotlighting. A review now takes about 30 minutes to build, where account reps previously assembled each one by hand over 3 to 4 hours.